**Name some backends that are actually suitable for `anthropics/anthropic` state. Or can it just live in Git?**

Git is out: never commit `.tfstate` files. Three suitable examples for the Anthropic Terraform provider are:

- S3 with a KMS key and least-privilege IAM
- GCS with a customer-managed key
- HCP Terraform

These are examples of a general requirement. Whichever remote backend you pick should offer encryption, versioning, access logging, access control and locking, and only the pipeline that applies the configuration should be able to read the state. The file that does belong in your repository is `.terraform.lock.hcl`, which records the provider release that `terraform init` selected.